**Q: Just installed Claude Code and I feel like I'm using about a tenth of it. Is there some built-in tutorial, so I can learn without leaving the terminal?**

Try typing `/powerup` at the prompt. Claude Code 2.1.90, released April 1, 2026, added that slash command, which offered interactive lessons teaching Claude Code features with animated demos. You work through the lessons and watch the features demonstrated, rather than reading a description of them.

If the command isn't recognized, your install may be older than 2.1.90, the version that introduced it. Run `claude --version` in your terminal to see which version you have.